**`reference_id` as an opaque evaluation tag**

`reference_id` is a verdict field in Inference hooks (Claude Enterprise only) that holds the AI security server's own ID for an evaluation. It is a string or null, at most 50 characters from `[A-Za-z0-9._:/-]`. Anthropic records it on the denial's `inference_hooks_request_denied` compliance activity, and the end user never sees it. Request content and personal data must stay out of it. A malformed value is dropped silently, and the `action` is honored anyway.

```json
{
  "action": "deny",
  "reference_id": "scan_01HXPT4R9V"
}
```